**Q: HIPAA readiness is enabled on our org. Will the Claude API stop us if we send PHI through a feature that isn't eligible?**

Don't depend on it. With HIPAA readiness enabled, keeping protected health information (PHI) out of any feature marked "No" for HIPAA in the eligibility tables is your responsibility. The browser use tool shows why: it isn't covered under HIPAA readiness, and requests that include it are not blocked.

Some ineligible features do produce a `400` error that names them:

```json
{
  "type": "error",
  "error": {
    "type": "invalid_request_error",
    "message": "The requested features are not available for HIPAA-configured organizations: code_execution."
  }
}
```

In that case, remove the named features and retry. A request that goes through doesn't prove that its features are covered.